**`relay authenticated`: which token it confirms**

The text `relay authenticated` in an MCP tunnel client's log refers to one credential, the connect token. A Claude Enterprise MCP tunnel uses tunnel tokens that include a setup token and a connect token, and this line shows that Anthropic accepted the connect token. When verification after a forward proxy setup passes, the `relay authenticated` lines also list the names of your routes, on Helm and on Docker Compose.